**Q: If I run the build script in anthropics/anthropic-cli, the executable lands right at the top level of the repo, correct?**

Correct. Running `./scripts/build` produces a standalone binary named `ant` and puts it in the repository root:

```sh
$ ./scripts/build
```

`ant` is the official CLI for the Claude Platform, and CONTRIBUTING.md in anthropics/anthropic-cli presents this script as the alternative to `scripts/run`. The run script builds the CLI from source and runs it, while the build script is the one to choose when you want a standalone `ant` binary, which you will find in the root directory afterward.